**Two endpoints, two needs: which way do I read each Claude stream?**

*Our C# service has a report endpoint that returns only the finished answer and a chat endpoint that shows text live. What should each one use?*

Decide by whether the endpoint touches individual events. With the Claude API C# SDK, the report endpoint cares only about the finished `Message`, so one line is enough:

```csharp
var message = await client.Messages.CreateStreaming(parameters).Aggregate();
```

The chat endpoint has to handle events, so it collects them while reading:

```csharp
var aggregator = new MessageContentAggregator();
await foreach (RawMessageStreamEvent streamEvent in client.Messages.CreateStreaming(parameters).CollectAsync(aggregator))
{
    // handle streamEvent
}
Message message = aggregator.Message();
```

Streams from `client.Beta.Messages` use `BetaMessageContentAggregator` for the collecting role. Never apply both techniques to one stream: each pass over it sends a new request to the API.